The `desktop` block is an optional part of a Claude apps gateway policy that sets Claude Desktop settings directly. Add it alongside `cli` and write settings from Claude Desktop's managed configuration reference as flat key names:

```yaml
managed:
  policies:
    - match: {}
      cli:
        availableModels: [claude-sonnet-4-6]
      desktop:
        disableAutoUpdates: true
```

Leave out any key that Claude Desktop reads only from MDM or local files, such as `bootstrapUrl`, because the gateway rejects those at boot.